**Looking up an organization member by address in the Claude API**

Someone who knows a colleague's email address but needs that person's user ID or organization role can filter the member list by the address. In the Claude API, the address is sent as an email-format string in the optional `email` query parameter of `GET /v1/organizations/users`, the endpoint called List Users. The `id` and `role` fields of the returned user object then supply the missing details.

```bash
curl -G https://api.anthropic.com/v1/organizations/users \
    --data-urlencode 'email=user@example.com' \
    -H 'anthropic-version: 2026-10-21' \
    -H "Authorization: Bearer $ANTHROPIC_API_KEY"
```